A team runs a chess coaching service and is moving it to Claude Opus 5.6. The engineer wants the model to reason about positions before commenting, and the only notes he has describe extended thinking, the Claude API feature whose parameters include `budget_tokens`.

Those notes cover a different topic from the one with examples for his model. Claude Platform documents adaptive thinking separately from extended thinking. Adaptive thinking works with effort levels, the Claude API settings that trade cost against quality, and its page carries usage examples written for Claude Opus 5.6 along with the setup steps. He can fetch it as Markdown, since docs URLs ending in `.md` return that format:

```bash
curl https://platform.claude.com/docs/en/build-with-claude/adaptive-thinking.md
```

From there he takes the setup, picks an effort level for the coaching feature, and starts from the Claude Opus 5.6 examples.